`tool_choice` has four types on Claude Fable 5: `auto`, `none`, `any` and `tool`. On `claude-fable-5-2` (Claude Fable 5.2), two of them survive, `auto` and `none`. The two that force a tool call, `{type: "any"}` and `{type: "tool", name: "..."}`, get a 400 `invalid_request_error`. The token counting endpoint applies the same rule, so counting tokens for such a request fails as well. This setting still works for a turn that must not call tools:

```json
{"tool_choice": {"type": "none"}}
```